A 400 error when creating a Claude Managed Agents (beta) cloud environment can come from one particular combination: `packages` lists software to install, networking is `limited`, and package manager access has not been turned on. The API rejects that request even if `allowed_hosts` lists the registry hosts. The fix is to set `allow_package_managers` to `true` in `networking`, written in Python as:

```python
"networking": {"type": "limited", "allow_package_managers": True},
```